A computational chemist has spent years setting up modeling tools on his Windows 11 PC. When Claude Science (beta) runs code on that PC through the Claude desktop app, his tools are out of reach. The reason is the default setup: on a Mac or Windows PC, code runs in a virtual machine that is separate from the computer's other software.

Claude Science can instead run code directly on the computer, which lets it use the installed software. This option covers Apple silicon Macs, Linux computers, and Windows 11 PCs, so his machine qualifies. On Team and Enterprise plans, an admin must allow it first. The trade-off is that his files are less protected than they are in the virtual machine, so he should weigh that against needing those tools.